A language-learning app uses several Claude models for lessons, quizzes, and practice dialogues. Its developer wants the generated text marked as AI-written and has heard that some request options can interfere. Before auditing every call, he wants to know which models the advice concerns.

The mark is Anthropic's text watermark, and the advice is its sampling-settings guidance: omit `temperature`, `top_p`, and `top_k` if the output needs to carry the watermark. That guidance applies to six models:

- Claude Opus 4.6
- Claude Sonnet 4.6
- Claude Opus 4.5
- Claude Sonnet 4.5
- Claude Haiku 4.5
- Claude Opus 3 (model access on request)

He can compare the models his app calls against this list and audit the requests sent to any match. To learn which models and platforms the watermark covers overall, he should consult the support article "How Claude marks AI-generated content."